A support engineer browsing an open-source repository came across an incident thread in which someone named Priya Shah fixed a wave of CI failures in 37 minutes. He wanted to cite it in a team talk as a real case and wondered whether that was safe.

It was not. The file is `test-fixtures/corpus/threads/INC-2008.md` in Anthropic's anthropics/oncall-kit GitHub repository, a reference implementation for putting Claude in a team's incident channel. The `test-fixtures/corpus/threads/` folder holds a test-fixture corpus of incident threads, and INC-2008 is one of them. Its heading carries the label explicitly:

```
# INC-2008 — 2026-06-11 (FICTIONAL — test fixture)
```

Because of that label, the responder, the date and the outcome are all made up. He could show the thread as an illustration, described as fictional, but not as evidence of an event that happened.